**Which email domain a new Claude organization accepts for members**

The address used when setting up a Claude Team or Enterprise organization affects the rest of the team. Suppose the creator signs up as dana@example.org. The part after the @ sign, example.org, becomes the allowed email domain for that organization's team members. More domains can be added later by an Owner, provided the organization does not use domain capture.